**Can an undone Claude for M365 swap be redone?**

After an administrator on Windows undoes a store swap, a user may want the removed Claude for M365 chats and skills again. Whether that is possible depends on the format of what was moved out. The newer format, one folder called precisely `https_pivot.claude.ai_0`, is beyond the restore steps and must never be copied back. The older format can return, provided all restore steps are run from the beginning, since an update may have shifted Office to a different folder. The sign of the older format is a `.leveldb` folder, used together with a `.blob` folder if one was moved.